**Q: Can I just drop `scheduled_review.py` into the repo it reviews? It seems tidier to keep everything together.**

No, the script refuses that layout at startup. The Claude Cookbook's scheduled reviewer, a Python Claude Agent SDK script, runs from a service directory that holds its session file, `.last_review_session`, and that directory belongs outside the reviewed repository. Kept apart, a clean checkout or branch switch can't delete the session file, and the file never appears among those the reviewer reads.

Nesting in either direction produces a usage line:

- `reason=service-directory-inside-repository` when the service directory sits in the repository.
- `reason=repository-inside-service-directory` when the repository sits in the service directory. A trial such as `python scheduled_review.py demo_repo` from the recipe's own directory hits this one.

A separate location such as `/srv/reviewer` avoids both.